Priya maintains the member portal for a community choir and is adding a page for remote rehearsals. She wants a complete frame, with sizing included, that fills the width of the content area.

The basic embedding example in the "Web SDK Embedding" guide of the Zoom plugin, a partner-built Claude plugin in Anthropic's knowledge-work-plugins repository, provides one for the parent page:

```html
<iframe
  id="zoom-frame"
  src="https://your-app.com/meeting-page"
  allow="camera; microphone; display-capture; autoplay; clipboard-write"
  sandbox="allow-scripts allow-same-origin allow-forms allow-popups"
  style="width: 100%; height: 600px; border: none;"
></iframe>
```

Compared with the guide's minimal configuration, this version adds `autoplay` and `clipboard-write` to the `allow` permissions and `allow-popups` to the `sandbox` flags. The inline style makes the iframe 100% wide and 600px tall, with no border. Priya changes `src` to the page where her Zoom SDK runs.